**If I make manual approval the starting point for Cowork in my organization, will that override what people already chose or disturb their scheduled tasks?**

It will do neither. On a Team or Enterprise plan, turning off **Start new tasks in "Automatically approve" mode** in Organization settings > Capabilities keeps "Manually approve" as the default in Claude Cowork. Anyone who has already picked a mode holds on to that choice, and scheduled tasks aren't affected. The setting fixes only the default, since members can switch modes within any session. To remove "Automatically approve" from the mode selector altogether, turn off the separate setting **Allow "Automatically approve" mode**.